# Configuration review: a `*` domain entry in Claude Tag

An admin proposed the following entry in the **Add a domain** dialog so that Claude, working in Slack through Claude Tag, could call any public API through Agent Proxy, the proxy that handles requests from a channel's sandbox.

```text
Domain:   *
Ports:    (none assigned)
Advanced: Read-only
```

**Comment 1: the domain is right.** A lone `*` is the way to allow every host for requests that pass through Agent Proxy.

**Comment 2: assign ports.** A `*` entry needs them. It admits requests to any host only on the ports it lists.

**Comment 3: check the methods.** The proposal mentions creating records on outside services. New entries are **Read-only**, which excludes `POST`, `PUT`, `PATCH`, and `DELETE`. Choose **All methods** or **Custom** under **Advanced** if the work sends those.

**Comment 4: don't expect authentication.** The proposal assumes the team's Datadog key will follow Claude to other hosts. It won't. A `*` entry never carries a credential, and each connector's credential travels only to that connector's allowed websites. Allowed requests to hosts that no connector covers go out with no credential. Requests to a federated connection's hosts can also go through without one while `*` is active.

**Comment 5: state where the sessions run.** In an Anthropic-hosted environment, private and internal network addresses and cloud metadata endpoints stay blocked even with `*`. A self-hosted Agent Proxy behaves differently: it refuses session requests to link-local and known cloud metadata addresses, but it connects to private address ranges. Confirm which case applies before approving.

**Verdict:** revise the ports and methods, drop the assumption about the Datadog key, and answer comment 5.